Request-level `allowed_domains` on a Claude API web tool works together with any organization-level domain restrictions configured in the Claude Console. The request's list must be a subset of the organization's allowed list, and an entry outside that list causes a validation error. If the request's allowed list contains a domain that the organization blocks, the API rejects it with a `400` error naming the conflicting entries.